Picture an employee who works in Cowork during the first half of a month and uses Cowork's features from claude.ai chat in the second half. No single day needs to mix the two, yet the month holds both kinds of activity, so the employee can be counted twice across products. In the Claude Enterprise Analytics API, this overlap between chat or Cowork and Chat and Cowork unified applies to weekly counts as well as monthly ones.